**Q: Our connector sign-up went live, and my test from the listing failed. Can I pause it? And how do I retry as a fresh user?**

You can pause it through Anthropic support: ask them to turn off the **Continue with Claude** dialog box while you fix the cause. That dialog box is what Claude shows to people who add your connector, as part of the Sign in with Claude beta. Turning it off takes about 2 hours.

To repeat the test as a new user, reset three things. Remove the connector from Claude, delete the test account in your product, and log out of your product.